A solar installer's dashboard crashes while showing the byte count of each note its site-survey agent has saved. It fails on a row that looks like a folder name.

That row is a `MemoryPrefix`. When `memory_stores.memories.list` lists a Claude Managed Agents memory store hierarchically, it returns two kinds of entry. A `Memory` is one stored text file. A `MemoryPrefix` is a directory-like node with `type: "memory_prefix"` and just a `path`. Code therefore checks `type` before touching memory fields such as `content_size_bytes`. A safe version in the Python SDK:

```python
for m in client.beta.memory_stores.memories.list(store.id, path_prefix="/sites/"):
    if m.type == "memory_prefix":
        print(f"folder: {m.path}")
    else:
        print(f"{m.path}: {m.content_size_bytes} bytes")
```

The same check applies before reading `content_sha256`. Memory stores are a public beta under the `agent-memory-2026-07-22` header, which the SDK sets on these calls.